# Decision guide: which variable turns off prompt caching in Claude Code?

Claude Code manages prompt caching, the reuse of already processed request content, automatically. Switching it off is occasionally useful for debugging caching behavior with a particular model or provider. Each switch is an environment variable that you set to `1`.

| You want caching off for | Set |
| - | - |
| Every model | `DISABLE_PROMPT_CACHING` |
| The default Haiku model | `DISABLE_PROMPT_CACHING_HAIKU` |
| The default Sonnet model | `DISABLE_PROMPT_CACHING_SONNET` |
| The default Opus model | `DISABLE_PROMPT_CACHING_OPUS` |
| Fable only | `DISABLE_PROMPT_CACHING_FABLE` |

**Are you testing the default Haiku model?** "Default" here means the model that the `haiku` alias resolves to. The Haiku variable removes caching everywhere that model runs. That includes the main conversation when it is your main model, provided you run Claude Code v2.1.283 or later.

**Are you testing your default Sonnet or default Opus?** Use the matching variable. Each one covers only your default version of that model.

**Are you testing a Sonnet or Opus version that is not your default?** The family variable will not reach it. Suppose your default Sonnet is Sonnet 5.6 and you are investigating Sonnet 5: `DISABLE_PROMPT_CACHING_SONNET` leaves Sonnet 5 cached. Use the general variable instead, keeping in mind that it applies to all models:

```bash
DISABLE_PROMPT_CACHING=1 claude -p "hello" --output-format json
```

**Are you testing Fable?** `DISABLE_PROMPT_CACHING_FABLE` affects Fable and leaves caching on for other models.